Enterprise Frontier Safeguards (EFS, in beta) writes Sealed Safety Data, the encrypted prompts, responses and model reasoning from Claude requests, to a bucket that the customer owns. EFS supports connecting more than one such bucket in the same AWS account. The requirement is separate infrastructure definitions: each bucket needs its own CloudFormation stack or its own Terraform folder.